The Gene Expression Model, abbreviated GEM, is what the Synthesize Bio platform uses to generate data for its Claude plugin. A user describes an experiment in words, for example "tumor vs normal lung tissue" or "KRAS knockout vs control." According to Synthesize Bio's listing in the Claude marketplace, the platform then generates realistic human expression profiles for that experiment using GEM.